Circleback, the meeting intelligence company, tested multiple AI models and open-source alternatives before it chose Claude. Anthropic's case study on Circleback reports that the key differentiator for Claude was quality over efficiency. Co-founder Kevin Jacyna explained the preference this way: “Claude’s writing feels more human and is nicer to read.” At the time of the case study, the Claude models running in Circleback's platform were Claude Haiku 3.5 and Claude Sonnet 4.